# How to Size a Redline with /vendor-ai-review

A redline is a marked-up set of proposed edits to a counterparty's contract. The `/vendor-ai-review` skill in the ai-governance-legal plugin (anthropics/claude-for-legal) directs Claude to edit vendor AI agreements at the smallest possible granularity, because a redline is "a negotiation artifact, not a rewrite."

Start from the playbook position, meaning the team's recorded stance on the term, and pick the smallest edit that achieves it:

1. **Try a word before a phrase.** Change "twelve (12)" to "twenty-four (24)".
2. **Try a phrase before a sentence.** Change "paid by the Buyer" to "paid and payable by the Buyer".
3. **Restructure a subclause before replacing the sentence.** Adding "(a)" and "(b)" can split a compound condition.
4. **Replace a sentence before replacing the clause.**
5. **Replace a whole clause only under one condition.** The counterparty's version must be so far from your position that surgical edits would be harder to read than a fresh draft.

If you reach step 5, disclose it in the transmittal. The skill's sample wording is: "We've replaced §8.2 rather than marking it up because the changes were extensive. Happy to walk you through the delta."

The skill gives its reasons. Wholesale replacement is aggressive, makes the other side re-read the entire clause, and throws away drafting that was fine. Striking a word or inserting a phrase signals specific asks, and such edits are faster to read, understand and accept.

For close calls, the rule is "When in doubt, smaller." According to the skill, a surgical redline leads a client to trust that you read carefully, whereas a wholesale replacement leaves the client wondering whether you read at all.